**Worked example: inspecting one Slack workspace with Terraform**

An administrator knows a workspace by Slack's identifier, `T0123ABCD`, and wants to learn which settings levels contribute to Claude's instructions there. The Anthropic Terraform provider (public beta) answers this through the `anthropic_beta_claude_tag_slack_workspaces` data source.

```hcl
data "anthropic_beta_claude_tag_slack_workspaces" "one" {
  slack_workspace_id = "T0123ABCD"
  include_inherited  = true
}

output "instruction_levels" {
  value = {
    for w in data.anthropic_beta_claude_tag_slack_workspaces.one.items :
    w.slack.workspace_id => w.sources.instructions
  }
}
```

The filter matches the value that each item exposes as `slack.workspace_id`. That read-only string is Slack's own identifier for the workspace and starts with `T`. The result holds this workspace alone, or nothing when it is not set up.

The output maps the identifier to `sources.instructions`. Unlike the other members of `sources`, this one is an Attributes List, with an entry for every settings level that contributes text. The broadest level comes first, and the order is the order in which the pieces are joined into `instructions`. An empty list means that no level contributes any text.

A `T` identifier can appear in a second place, with a different meaning. The `slack_grid_channel` level under `sources.enabled` has its own `slack` attribute, which holds Slack's identifiers for the channel under another workspace. There, `workspace_id` names the workspace that the channel is in, and `channel_id` names the channel, starting with `C` or `G`, as in `C0456EFGH`.